**Q: With the `sandbox` block from Claude Code's HIPAA settings example, every shell command in a session is sandboxed, even ones I type myself. Yes?**

Not every one. The Bash commands Claude runs start in the sandbox, but two kinds run outside it: commands that match a developer's own `excludedCommands` entries, and commands a developer types at the `!` prompt.

The block sets three other rules. Claude Code (local mode) exits at startup if the sandbox can't start. Only managed settings, the organization's deployed `managed-settings.json`, can list the hosts that sandboxed commands reach. Credential files and credential variables are hidden from those commands.